**Briefing: Zscaler MCP Server in the Claude marketplace**

Zscaler MCP Server is a plugin that appears in the Claude marketplace on claude.com. Its listing carries the label "Anthropic verified".

The entry is found under the plugins path of the marketplace, at this address:

```
https://claude.com/marketplace/plugins/zscaler-mcp-server
```

The last part of that address, `zscaler-mcp-server`, is the plugin's name written in lowercase with hyphens in place of spaces. The heading on the page gives the name in full as Zscaler MCP Server.

Two items accompany the name on the listing. One is the "Anthropic verified" mark. The other is a field titled "Plugin source", which is followed by the words "View source".